The change-request form at a parking-garage operator has four blanks: direction, destination, port and protocol. A developer must fill them in so Claude can reach the occupancy MCP (Model Context Protocol) server in the company data room.

With MCP tunnels on Claude Platform (research preview, access by request), the answers come from how cloudflared behaves. This connector container runs inside the network and dials out to the tunnel edge, a set of Cloudflare edge servers. The form reads:

- Direction: egress only
- Destination: `198.41.192.0/19` and `2606:4700:a0::/44`
- Port: 7844
- Protocol: TCP and UDP

The inbound section of the form stays empty. No inbound port is opened, because MCP requests from Anthropic arrive over the connection that cloudflared has already established from the inside.